Reading a chart screenshot alongside a long report and writing back an analysis calls for a model that accepts both images and text and replies in text. It also helps to have plenty of room: a 1M-token context window, and up to 128K output tokens per response on the synchronous Messages API. Those are the specifications of Claude Fable 5.1, the legacy Fable model called `claude-fable-5-1` on the Claude API.